**New models sometimes leave my favorite features lagging behind. Did I have to wait for the advisor tool on Claude Opus 4.8?**

There was no wait. The advisor tool added support for Claude Opus 4.8 (`claude-opus-4-8`) on May 28, 2026, the day the model launched. Two other Claude Platform features picked up the model on that same date: computer use and task budgets. So a project that relied on any of those three, the advisor tool, computer use, or task budgets, had Claude Opus 4.8 support from launch day. More broadly, Claude Opus 4.8 arrived with the same set of tools and platform features as Claude Opus 4.7.